Project tags classify Claude Enterprise usage and cost, and the Admin API that manages them is in beta. Two Enterprise Admin API key scopes apply. `read:project_tags` reads the organization's tags, the list of values for each tag, and the tags set on each project. `write:project_tags` adds values to a tag's list and sets or removes the tags on a project. Either scope acts on projects across the whole organization, with private projects included.